**"Waiting on human review from any person (1/2)"**

A finished check titled **Waiting on human review from any person (1/2)**, listed as required in GitHub's merge box, is the expected result of the last step of enforcement. To produce it, submit a pull request that touches a file under `.claude/`, a location where both starter policies ask for two people. Seeing the title and the required label together confirms that Claude Approvals blocks a merge in that repository.